An engineer on a platform team is asked to record, on each customer's user profile, a statement about policy, and to take it back later if it no longer holds. His first draft calls the beta resource as usual and passes no beta value.

The field for this is `policy_attestations`, added to beta user profiles in version 1.18.0 (2026-12-07) of the Anthropic TypeScript SDK. Reading or writing it requires passing this beta value:

```
platform-efs-attestation-2026-11-05
```

He has to pass it himself, because from 1.18.0 the beta user profiles resource no longer sends a beta value by default. Each value in `policy_attestations` is an object, or `null` to withdraw it.

The eligibility list methods (list, retrieve, download), added in the same release, work differently: they send that beta value themselves, so those calls need nothing extra.